**Resource subscriptions already tell me when something changes. Isn't that the same as checking on a long-running MCP job?**

Not quite, because the direction differs. SEP-1686, the Model Context Protocol tasks proposal created 2025-10-20, pointed out that resource subscriptions are push-based: the client waits until a change notification arrives instead of asking for status itself. That works for some use cases. It doesn't cover a client that needs to check proactively and deterministically whether work is still progressing.

That active check was the original intent of the tasks proposal, which introduced a task ID that a client can use to query the state and results of a task. SEP-1686 is kept as a historical record of an experimental feature, and the current MCP specification has the authoritative requirements.